**Q: So a rollup rule only counts as ineffective when it has produced basically nothing and also matches basically nothing today?**

That's right. The tres-rollup-review skill in the TRES Finance plugin for Claude Code requires both conditions before an existing rule is considered ineffective: almost no rollups produced so far, and almost no sub-transactions matched now. A rule with a history of rollups and few current matches does not meet that test. If its filter looks stale, such as a `methodId` that no longer matches new transactions, the skill tells Claude to say exactly that and give the produced-versus-current numbers, rather than calling the rule "useless".